A logistics-simulation vendor prototyped on the Claude API with Claude Mythos 5.2 guiding a Claude Sonnet 5.6 agent. Production will run on Claude Platform on AWS, and the engineer asks whether that guide can come along.

The feature is the advisor tool: an executor model consults a higher-intelligence advisor model mid-generation. On Claude Platform on AWS it is in beta on both the Messages API and Managed Agents for these models:

- Claude Fable 5.2, 5.1 and 5
- Claude Opus 5.6, 5.5, 5, 4.8, 4.7 and 4.6
- Claude Sonnet 5.6, 5.5, 5 and 4.6
- Claude Haiku 5.5 and 4.5

No Claude Mythos model appears there, unlike in the Claude API list. The engineer should replace `claude-mythos-5-2` with an advisor that AWS lists and Sonnet 5.6 accepts, such as `claude-fable-5-2` or `claude-opus-5-5`.